`max_tokens` normally sits above `budget_tokens` in a Claude API request with manual extended thinking (`thinking: {"type": "enabled", "budget_tokens": N}`): the budget must be the smaller number, which leaves room for the response. Interleaved thinking, where Claude thinks between tool calls, lifts that rule. The budget then spans all thinking blocks within one assistant turn, meaning a whole tool-use loop, so `budget_tokens` can exceed `max_tokens`. Manual mode gets interleaving from the `interleaved-thinking-2025-05-14` beta header on Claude Sonnet 4.6 (deprecated there), Claude Opus 4.5, Claude Sonnet 4.5 and Claude Haiku 4.5.